**Allowing specific shell commands across an agency**

Approving a short list of shell commands for everyone is not possible in Chat or Cowork on Claude for Government, where control stops at enabling, disabling, or requiring approval for the **Web search**, **Web fetch**, and **Shell commands** tools. Code sessions get no allowed-commands list from the Config page's **Claude Code** section either. One mechanism can allow single commands, and only in Code sessions that the organization's Claude Code settings do not reach: permission rules in a Claude Code managed-settings file on the device.